`OfTool` is the field of `anthropic.ToolUnionParam` that holds a pointer to a tool definition, an `anthropic.ToolParam`, in the Claude Go SDK. The wrapping is required: the `Tools` slice of `anthropic.MessageNewParams` takes `ToolUnionParam` values, so each `ToolParam` is placed inside one before a Messages API request can use it. Here `addTool` is a `ToolParam` defined earlier, and the `&` passes its address:

```go
tools := []anthropic.ToolUnionParam{{OfTool: &addTool}}
```